**Troubleshooting: a Claude prompt cache hit rate estimate that doesn't fit the traffic**

**Symptom.** A team with no Claude API usage data predicted its cache hit rate by dividing the day by the request count and comparing that average gap with the cache TTL, the period a cache entry stays alive. The prediction came out as all hits or all misses, which is implausible for traffic that comes in waves.

**Cause.** The average-gap comparison ignores burstiness. Either of the two methods below is better.

**Fix when request timestamps are logged.** Sort them and walk the list, scoring a hit each time the gap from the preceding request is <= the TTL. Looking back one request is sufficient, since a cache read refreshes the entry. Repeat the walk for every TTL the platform offers. The difference in results between durations is the most that moving to the longer TTL could gain on this traffic.

**Fix when only aggregate volume is known.** Approximate the requests as Poisson arrivals:

hit rate ~ `1 - e^(-lambda·TTL)`

Here lambda is requests per second.

```python
import math

def approx_hit_rate(requests_per_second, ttl_seconds):
    return 1 - math.exp(-requests_per_second * ttl_seconds)
```

When lambda multiplied by the TTL equals 1, the average gap equals the TTL, and the formula gives about 0.63. A product of 3 gives about 0.95.

**Lasting fix.** Start recording `response.usage` on each request. With those logs the hit rate is measured, and the measurement costs nothing in API spend.